**Making generated tests match a project's existing style**

One way to get tests written in a project's own style is to package sample tests inside a Claude Code skill and point Claude at them. The claude-code-setup plugin in anthropics/claude-plugins-official shows this in the skills reference of its claude-automation-recommender skill. A unit test and an integration test go in an `examples/` folder, and the skill's instructions link to both:

```yaml
Reference these examples for the expected patterns:
- Unit tests: [examples/unit-test.ts](examples/unit-test.ts)
- Integration tests: [examples/integration-test.ts](examples/integration-test.ts)
```

Only the user can trigger it, because it carries `disable-model-invocation: true`. The example is named `gen-test` and is stored at `.claude/skills/gen-test/`.